**Gating on tool schemas and load testing a tool**

A CI job that should treat the schema portability check on an MCP server's tools as a gate adds `--strict` to `--method tools/list` in the MCP Inspector CLI client; that method requires nothing else. Invoking a tool takes a mandatory `--tool-name`, with optional input from either `--tool-arg` or `--tool-args-json`, and repeated invocation for load testing comes from `--load`. Those flags go with `tools/call`.

```bash
mcp-inspector --cli node build/index.js --method tools/call --tool-name mytool \
  --tool-args-json '{"zip":"10001"}'
```